**Question:** Which settings make Claude summarize at 100k input tokens and then hand control back to my Python app before answering?

**Answer:** Use threshold compaction, which is in beta on the Messages API, and add two fields to the `compact_20260112` edit. `trigger` moves the threshold from the default of 150,000 input tokens to 100,000. `pause_after_compaction` makes the API pause after compacting, so your application can put recent turns back after the `compaction` block that holds the summary. The edit goes in the `edits` list of `context_management`:

```python
response = client.beta.messages.create(
    betas=["compact-2026-01-12"],
    model="claude-opus-5-6",
    max_tokens=16000,
    messages=messages,
    context_management={
        "edits": [
            {
                "type": "compact_20260112",
                "trigger": {"type": "input_tokens", "value": 100000},
                "pause_after_compaction": True,
            }
        ]
    },
)
```

After a pause, your code sends another request to get Claude's reply.